**Glossary of memory terms in Claude Managed Agents**

These terms belong to the memory store feature, which is in beta.

**Fresh context.** The default starting point of every session. Nothing the agent accumulated in an earlier session is present, because that state ended with the session.

**Memory store.** A collection of text documents optimized for Claude and scoped to one workspace. It carries information from session to session, for example what a user prefers, how a project does things, which mistakes were made before, and background on the domain.

**Memory.** One document in a store, addressed by a path like `/formatting_standards.md`. Developers can read or edit it themselves through the API or the Claude Console, whether to tune what the agent knows or to move content in and out.

**Memory version.** An immutable record created each time a memory changes. Together, versions show what the agent wrote and make point-in-time recovery possible.

**Description.** The `description` field set when a store is created. It goes to the agent and explains the store's contents.

**Mount note.** Text added to the system prompt automatically for each mounted store, pointing the agent to the place to look. Amazon Bedrock uses service-run memory tools rather than a mounted directory.

**Environment worker.** On self-hosted sandboxes, the component you run that downloads every attached store before the agent's tools execute and keeps that copy in sync. It takes the place of a live mount. Self-hosted sessions can't use memory stores on Claude Platform on AWS or on Claude Models on Google Cloud (Anthropic managed).